**Q: Every entry in our `allowedEgressHosts` is an object. Why isn't the built-in browser in Claude Desktop 3P restricted by it?**

Object entries don't count for the built-in browser. When every entry in `allowedEgressHosts` is an object, the list places no limit on the browser at all.

To make such a list allow no site, keep your objects and also add the entry `"none.invalid"`.

One more step applies if `builtinBrowserDefaultDomainPolicy` is `block`, the policy that lets Claude open only sites you allow. In Claude Desktop 20.12914.0 or later, `"none.invalid"` doesn't close the sites in `builtinBrowserAllowedDomains`, so empty that list as well if Claude should open no site.